**What the Claude 4 Invite Contest prize meant for different subscribers**

Every winner of the Claude 4 Invite Contest was awarded four months tied to the Max plan, yet the practical effect varied with the subscription that the winner already held. As Anthropic described it during the contest, Max bundled the Claude app with Claude Code, offered the highest individual usage limits, and gave priority access to the most advanced features. Max 5x and Max 20x were its two usage levels named in the prize terms.

| Plan before winning | Prize | After four months |
|---|---|---|
| Free | Four months of Max | Back to Free |
| Pro | Four months of Max | Back to Pro |
| Max 5x | $100 off coupon for four months, making the plan completely free | Original Max 5x subscription |
| Max 20x | $100 off coupon for four months, with $100 per month still due to keep 20x usage | Original Max 20x subscription |

For existing Max subscribers, the coupon did not touch the month in progress. Its four months started with the following one.

The discount was the same size at both Max levels. A Max 20x winner who stayed at 20x received $400 off in total and paid $400 across the same four months, while a Max 5x winner paid nothing.

One extra step applied to winners subscribed through iOS: the App Store subscription had to be canceled before the free month credits could be applied.

The last column of the table reflects a single rule. Once the four prize months ran out, the winner was placed back on the original subscription or plan.